**The agent talks about a memory store that isn't there**

*I set `memory_sync_interval=None` in Python, thinking it meant "use the default". Now my self-hosted Claude Managed Agents session looks for memories and finds none. What did I do?*

`None` disables memory support on that `EnvironmentWorker`. The equivalents are `null` for `memorySyncIntervalMs` in TypeScript and `-1` for `MemorySyncInterval` in Go.

A disabled worker neither downloads nor syncs memory stores. A session with stores attached runs without them, even though its system prompt still describes them, which matches what you're seeing. Reserve this setting for workers whose sessions attach no memory stores. For this worker, use the 15-second default or any interval of at least 5 seconds. The feature is in beta.